Event streams, worker polls, and health probes draw on one shared allowance if you limit connections on a self-hosted Claude Managed Agents server. When the allowance is used up, an incoming connection has to wait for an open one to close, unless its client abandons the attempt first. Probes wait as well, and on Kubernetes the kubelet restarts the pod if that wait runs too long. The limit is `server.max_connections` (`CMA_SERVER__MAX_CONNECTIONS`), which is off at its default of `0`. It applies to the listen address, `server.addr` (`CMA_SERVER__ADDR`), `127.0.0.1:8400` by default.